**Annotated algorithm: uploading a plugin version without blind retries**

The outline below is pseudocode for a caller of Create a version in the Claude Plugins API. It assumes that SDK retries are off (`max_retries` set to `0` in Python), so each call sends one request.

```
baseline = the plugin's latest_version_id
notes    = a value unique to this build

repeat up to your own limit:
    send Create a version with release_notes = notes
    on success: use the version in the response; stop
    on registration_pending or a non-5xx error: handle by status; stop
    on another 5xx or no response:
        list the plugin's versions
        candidates = versions newer than baseline
        if a candidate is yours: use it; stop
        wait with backoff

contact support with the request_id
```

**The baseline.** Recording `latest_version_id` before the upload separates existing versions from ones that the failed attempt may have stored. A caller that skipped this step looks at the versions created since its first attempt.

**The notes.** A candidate is yours when its `created_by` is an `api_actor` with your key's `api_key_id`. When several runs share the key, or you do not know the ID, also compare `release_notes` with what you uploaded. A distinct value for each build is what makes that comparison useful. A candidate that you cannot identify counts as not yours.

**The resend.** Finding no version of yours is the signal to upload again. It is not a guarantee: if the first attempt is stored after all, two identical versions remain on the plugin, and a single version cannot be deleted.

**The exit.** Uploads are spaced with backoff, and you choose the limit. On reaching it, stop sending and give support the `request_id`.